A bookstore chain's recommendation service runs on GitHub Actions, and its developer assumes the company will have to host some signing service so that Anthropic can tell which workflow runs are genuine. No such service is needed. GitHub hosts an issuer at `https://token.actions.githubusercontent.com`, and every GitHub Actions workflow run can ask it for a signed identity token.

Workload Identity Federation (WIF) on Claude Platform accepts that token in exchange for a short-lived Anthropic access token. The issuer address turns up in two places. Inside the decoded token it is the `iss` claim:

```json
"iss": "https://token.actions.githubusercontent.com"
```

On the Anthropic side, the developer registers the same address as the federation issuer's `issuer_url`:

```json
{
  "name": "github-actions",
  "issuer_url": "https://token.actions.githubusercontent.com",
  "jwks": { "type": "discovery" }
}
```

A job receives the token only when it has the `id-token: write` permission and requests it.